While testing an editor plugin that talks to MCP servers, Jun presses Escape on a question dialog. The plugin reports that he refused, although he never chose anything and only wanted the dialog out of the way.

The plugin is using the wrong response action. Model Context Protocol (MCP) elicitation, which lets servers ask users for information through the client, reserves `action: "cancel"` for a user who dismissed the request without making an explicit choice. The 2026-07-28 specification gives several examples: the user closed the dialog, clicked outside it or pressed Escape, or the browser failed to load. The `content` field is typically omitted:

```json
{
  "action": "cancel"
}
```

Jun's fix is to send `"cancel"` for these dismissals, in form mode and URL mode alike, and to keep `"decline"` for an explicit refusal such as clicking "No".